**Q: In Anthropic's SRE incident response agent webinar, does an engineer have to start the agent by hand when something breaks?**

No. In the build shown in "Cooking with Claude: Building an SRE Incident Response Agent," a webhook starts the agent. A webhook is an HTTP request that one system sends to another when an event happens. That webhook kicks off the Claude Managed Agent with a single API call, and the session is started from the webhook's payload, meaning the data the request carries. Starting a session from a webhook payload is one of the skills the webinar says viewers will learn. The human comes in at another point, giving the final call on the agent's action of opening a pull request.